Anthropic's Privacy Center, at privacy.claude.com, holds comprehensive information about data retention and handling for a Claude for Education account. The relevant part is the commercial customers collection. University administrators will find FAQs on Anthropic's policies there, along with terms of service details and information about privacy controls.